**What realistic policy text looks like in synthetic test data**

Several hundred words, headings or a Q&A layout, a neutral and professional tone, and specifics such as timeframes, fees, conditions and contact info: these traits make generated policy text resemble production input for a support chatbot. In production, the company or a developer would provide that text, likely from a knowledge base, CMS or database, and retrieval or static config would insert it. `claude-sonnet-5-5` gave this description in its planning text in the Claude Cookbook notebook "Generate synthetic test data for your prompt template" (Python SDK), for the template variable `DOCUMENTS`, which accompanies the customer's `QUESTION`.